**What protects the Vertex AI authorization code in Claude for Microsoft 365**

An authorization code from Google sign-in for Vertex AI cannot become an access token by itself in the Claude for Microsoft 365 add-ins, because the token endpoint asks for an additional secret that Anthropic does not possess. Each user's machine holds that secret in the add-in's configuration, and its only destination is `oauth2.googleapis.com` at the moment of token exchange. It belongs to the Google OAuth client the organization set up and is called the `client_secret`.